**`installedUpdateEnforcementEnabled`**

`installedUpdateEnforcementEnabled` is a Claude Desktop key for third-party (3P) deployments that turns on an automatic restart into a newer version already installed on the device. It works with `disableAutoUpdates` set, the key that stops automatic updates so that IT distributes each version. In that setup the open app shows **Relaunch to update**, and setting `installedUpdateEnforcementEnabled` to `true` makes Claude Desktop restart itself when nobody clicks it. The restart is off by default. On Windows it covers installs from the `.msix` package. Add the key only after devices have a version that supports it.